A user configures Claude Code for Microsoft Foundry, sends a message, and Claude Code refuses the resource setting. One cause is pasting a host name such as `my-resource.services.ai.azure.com`, or a whole URL, where only a name is allowed. The refusal appears at the moment a message is sent. The fix is to enter just the bare resource name, for example `my-resource`, as the value of `ANTHROPIC_FOUNDRY_RESOURCE`.